**Can I pick a Claude model once and count on it staying available?**

*We're planning a long-lived service on Claude Models on Google Cloud (Anthropic managed). I've been assuming that older models just remain around indefinitely.*

That assumption doesn't hold. Anthropic retires older Claude models regularly as safer and more capable models launch, so plan for the model that you choose today to be replaced at some point.

Anthropic publishes a **Model deprecations** page at https://platform.claude.com/docs/en/about-claude/model-deprecations. It lists all API deprecations and gives recommended replacements alongside them. For your service, look up the model that your code calls on that page. If the model appears as deprecated, the page's recommended replacement tells you which model to consider moving to.